**Prefix check test results and their limits**

A prefix check test on the Claude API confirms that thinking blocks are still valid, meaning the content before them wasn't changed. It passes when the run shows neither an error nor a `prefix_binding_mismatch` entry. The result covers just the blocks checked in the sessions you ran. Four conditions make it worthless: the session produced no thinking blocks; your code removes all thinking; the model doesn't have preserved thinking; or the beta header `thinking-binding-controls-2026-08-01` wasn't sent and the model might let failing blocks through without an error.